**Every pull request from our Claude agent needs a manual pass to delete helper scripts. Is there a one-liner for that?**

There is. Claude's latest models (Anthropic's guidance covers Claude 4.6 and later models and Claude Haiku 4.5) might sometimes create files such as Python scripts as a temporary scratchpad during agentic coding. To minimize how many remain afterward, tell Claude to clean up after itself. Anthropic's sample wording is:

```text
If you create any temporary new files, scripts, or helper files for iteration, clean up
these files by removing them at the end of the task.
```

Notice that this doesn't stop Claude from writing scratch files while it works. It asks for removal once the task ends, which preserves the improvement in outcomes that temporary files can bring.